To report one number for system mixing and one for cell type preservation on an integrated embedding, the Local Inverse Simpson's Index (LISI) can be computed twice and each result averaged with `.mean()`. After `from scib_metrics import lisi`, batch LISI comes from `lisi.ilisi_graph(adata, batch_key="system", use_rep="X_integrated")`, and cell type LISI comes from `lisi.clisi_graph(adata, label_key="cell_type", use_rep="X_integrated")`. The code that makes these calls and prints both means appears in the sysVI batch-correction reference of the scvi-tools skill, within the bio-research plugin of `anthropics/knowledge-work-plugins`.